**Q: When does the TRES wallet skill show me a preview of my on-chain wallets, and what does it look like?**

Step OC-5 of `tres-wallets-upload`, a skill in the TRES Finance plugin for Claude Code, sets a hard gate. Claude must not render the preview until both the validation step (OC-4) and the check against the Tres API for already-existing wallets are fully complete.

The preview is a plain-text markdown table, not an HTML widget:

```
| # | Name | Address | Network | Tags | Status |
|---|---|---|---|---|---|
| 1 | Treasury Hot | 0xABCD...1234 | ETHEREUM | defi | ✅ New |
```

It comes with a summary line, `X new | Y already exist | Z errors`. All errors are listed below the table with row number and description, such as `Row 3 (Bad Wallet): Invalid SOLANA address format`.